In Claude Managed Agents, `agent_toolset_20260401` is the entry in an agent's `tools` array that supplies the prebuilt tools, such as `bash`, `read` and `web_fetch`. The entry has three fields. `type` is required and holds the string `"agent_toolset_20260401"`. `default_config` is optional, is applied to all tools, and has the shape `{ "enabled": bool, "permission_policy": {...} }`. `configs` is also optional and lists overrides for individual tools. The smallest valid entry therefore contains only `type`:

```json
{ "type": "agent_toolset_20260401" }
```